**I want a $25 cap on my Managed Agents session, so I was going to send `"amount": 25.00`. Is that right? Could I set it in euros instead?**

Neither will work. In a Claude Managed Agents session budget (beta header `managed-agents-2026-04-01`), the `amount` inside `max_list_cost` is an integer written as a string, counted in the currency's minor units, which for dollars means cents. "50" is fifty cents and "2500" is $25.00, so your cap looks like this:

```python
budget={"type": "limit", "max_list_cost": {"currency": "USD", "amount": "2500"}}
```

USD is the only currency accepted. The value remains a string and fractional cents are rejected, which means float rounding is never applied to your cap.